**Could the agent launch a dev server with `&` and leave it up for the rest of the session?**

It can start one, but don't count on it staying up. In a Claude Managed Agents cloud environment with async tools (which let the agent work while tool calls run), a process that a `bash` call leaves in the background has three properties to know about:

- It doesn't keep the session `running`, so the session can go idle while the process is alive.
- It can stop when the sandbox gets no calls for a few minutes.
- It can outlive an interrupt, so a `user.interrupt` isn't a reliable way to shut it down.

Check that the server is still up before a step that depends on it, and stop it explicitly when it's no longer wanted.